**Q: Zoom app gets no engagement context. Why?**

The partner-built Zoom plugin for Claude (in anthropics/knowledge-work-plugins) names three likely causes in "Common Drift and Breaks", the troubleshooting guide of its Contact Center skill. One is that the app is not running in Contact Center context at all. A second is that SDK capabilities are missing from `config`. The third is an incomplete identity/context token path. The guide presents these as likely causes rather than a certain diagnosis, and it pairs them with checks on the running context, the capabilities, and the app manifest and feature toggles.